Because the deploy-preview.yml workflow in the Long-Horizon Coding Agent Demo searches workspace subdirectories for a `dist/` folder, a project that builds into some other directory should say so in its build plan. The same place in the plan records the command that runs the build, such as `npm run build`, the directory it writes to, such as `dist/`, and the expected contents: index.html, JS bundles and assets. That place is the top-level `<build_output>` element defined by `prompts/BUILD_PLAN_TEMPLATE.md` in anthropics/riv2025-long-horizon-coding-agent-demo, a repository that is archived and no longer maintained.